An operations analyst, Grace, wants one integration that can work across her organization's whole Zoom account instead of acting for a single employee. A teammate suggests having one person sign in and approve the app.

The OAuth flows guide in the Zoom plugin for Claude, which lives in Anthropic's knowledge-work-plugins repository, sorts Zoom's four flows by account access. Server-to-Server (S2S) OAuth and the Chatbot flow give account-wide access. User OAuth and Device Flow give per-user access, and in both of those a user authorizes the app.

The teammate's idea describes User OAuth, which is per-user. For Grace's goal, the guide points to S2S OAuth, meant for backend automation on one's own account, using an Account ID, Client ID and Client Secret. The Chatbot flow is account-wide too, but it is limited to Team Chat bot operations.